**A copied token goes stale**

To simplify permissions, a developer on a meal-kit support bot has the container's startup script copy the identity token to `/tmp` and points the Anthropic SDK at the copy. Later sign-ins to the Claude API are refused with `401 authentication_error`.

Under Workload Identity Federation, Anthropic rejects a JWT whose `exp` claim lies in the past by more than the 30-second clock-skew window. The copy never changes, so it eventually expires. Two things need confirming: that the identity provider is projecting a fresh token, and that the SDK is rereading the token file. The SDK rereads the path in `ANTHROPIC_IDENTITY_TOKEN_FILE` on every exchange, so it should point at the file that rotates on disk:

```bash
export ANTHROPIC_IDENTITY_TOKEN_FILE=/var/run/secrets/anthropic.com/token
```

That path is an example; the bot should use wherever its token is actually mounted.